A marketing agency creates a Claude workspace for each client campaign. After its provisioning script finishes, someone still opens the Claude Console and types in throughput caps by hand.

The Rate Limits API, part of the Admin API, lets the script do that step. To set or clear a workspace's limits for one rate limit group, such as the group covering a set of models, send a `POST` request:

```
POST /v1/organizations/workspaces/{workspace_id}/rate_limits/{rate_limit_id}
```

The path names the workspace and the group, so each request changes one group. `rate_limit_id` comes from the organization or workspace list endpoint, and the body carries a `limits` array of `{type, value}` entries.

A Console Admin API key works for authentication, while keys scoped to a single workspace don't. Setting workspace rate limits isn't available on Claude Platform on AWS.